While debugging a recipe suggestion backend, a developer wants to see the HTTP status and headers that came back with one of Claude's replies. The usual call hands over the message, so she considers repeating the request with a separate HTTP tool to inspect the rest.

A second request isn't needed. In the Anthropic Rust SDK, currently in beta, adding `with_response()` to a call returns the status, the headers and the body together. It goes between the method call and `.await`:

```rust
let response = client.messages().create(params).with_response().await?;
println!("{} {:?}", response.status(), response.headers());
println!("{}", response.into_body().text());
```

Here `response.status()` gives the status and `response.headers()` gives the headers. The message itself comes from `response.into_body()`, so `.text()` on it prints the recipe suggestion that Claude wrote, from the same call that produced those headers.